**`policy/schema.json` in scan-plugins**

`policy/schema.json` defines the output shape of the AI review in the scan-plugins GitHub Action (anthropics/claude-plugins-community), which scans external marketplace plugins for policy and safety problems. The schema has five required fields, and the review's answer consists of those five only. Organizations can supply their own private prompt through the `policy-prompt` input; whatever such a prompt asks for beyond the five fields goes into `violations`.